**Q: How much can I cram into an inline card in a Claude MCP App? I'd like four buttons, about ten fields, and a details view.**

That's over the limits on all three counts. An inline card is the compact MCP App component embedded directly in the Claude conversation, and Anthropic's design guidelines give it these constraints:

* Height auto-fits to the content, with no nested scrolling
* At most 2 actions, placed at the bottom of the card
* At most 4-5 data points
* No drill-ins, breadcrumbs, or multiple views
* No menus or popovers, only visible controls

Cut the four buttons to two, reduce the ten fields to four or five, and remove the separate details view. Hiding the extra actions in a menu isn't a way around the limit.